`Unable to get organization UUID` is one message Claude Code shows when `claude --cloud` or `claude --teleport` runs without a working claude.ai sign-in. Both commands require a claude.ai account, so an API key, a Console sign-in, or stale stored account details cause it. A related message begins `Cloud sessions need a claude.ai sign-in.` Sign in from your shell and then retry the command:

```bash
claude auth login
```

Inside a running session, `/login` does the same. An error that names a third-party provider has a different cause.